**We autoscale our self-hosted Claude Managed Agents servers on Kubernetes. I assume the chart upgrade brings them back once it finishes?**

Not in your setup. The upgrade has you stop the servers first by scaling their Deployment to zero replicas. When autoscaling is in use, the usual server chart command leaves them stopped:

```bash
helm upgrade cma-server kubernetes/server/chart --namespace cma-server -f cma-server-values.yaml --wait
```

Getting them running takes a separate two-step procedure, published under the title "Autoscaled servers". Read it ahead of the maintenance window and build it into your plan at the point where you upgrade the server chart. Afterwards, confirm the result by starting a session and asking the agent to run a command.